**Q: What actually happens when Claude "verifies" my phone? Does somebody call me?**

Expect a text message rather than a call. During phone verification for a new Claude account, a six-digit verification code is sent by text to the number you entered. You then type those six digits into the verification screen. Entering the code correctly confirms that you have access to that phone number, which is what the step checks. Because delivery is by text message, the number you provide has to be one that can receive texts.